`~~literature` is the placeholder for the Literature connector category in the Bio-Research plugin from Anthropic's anthropics/knowledge-work-plugins repository; plugin files use it for whichever literature tool the user connects. Three MCP servers are included under it: PubMed, bioRxiv and Consensus. Google Scholar and Semantic Scholar are named as other options for the same category.